**We're planning our own rollout and I'm curious what Cyera did to get people on board with Claude Cowork. What worked for them?**

Steve Klementowski, Cyera's VP of AI, pointed to employee enablement and executive buy-in. On the enablement side, Cyera ran about 20 department-specific sessions, held office hours twice a week, and kept someone from the AI engineering and data side on call 24/7 to fix pressing issues. The company also staged a day-long livestream in which Joe Tustin, Principal Technologist for Applied AI, showed off Cowork's capabilities. As for executive buy-in, Klementowski spoke at a few all-hands meetings about why the rollout was happening and when, so that everyone was prepared.